**Running a Claude Code hook only for switches to certain models**

A hook that should act when a Claude Code session moves to `claude-opus-5`, and ignore other switches, filters on the destination model. The name to use is the model's canonical name. Widen the filter with a pipe, as in `claude-opus-4-6|claude-opus-5`, or with a pattern like `.*opus.*`. The two events whose matcher reads this model name are `PreModelSwitch` and `PostModelSwitch`.